# Design note: dividing support work between platform and customer under Enterprise Frontier Safeguards

Our platform offers Enterprise Frontier Safeguards (EFS) to customers on Claude Platform. Some failures are ours to repair, some belong to the customer, and some need both. This note assigns an owner to four of them so that the support queue routes each one correctly.

**Owned by the customer: a 403 on a Safety Case response.** If we try to respond to a Safety Case and receive a 403 error, support checks whether the customer reviews that case from their own bucket. If so, we leave the response to the customer.

**Owned by the bucket holder: a 404 on reading a message.** Where we hold the bucket, we search it for the message's Transcript. Where the customer holds it, reviewing falls to the customer. The ticket therefore records who holds the bucket.

**Shared: bucket activation refused after we deleted a user profile.** We start by deleting the bucket's registration. We then register the customer's bucket again under their current user profile, choosing a new bucket name. The ticket stays open until we have given the customer the new file and commands from **Finish setup**.

**Owned by us: `key_profile_mismatch` when attaching a customer's key.** We read `user_profile_id` on the external key. The same field is `userProfileId` in Java, `userProfileID` in PHP, and `UserProfileID` in C# and Go. Deleting the external key and adding the customer's key again is an option when two conditions hold together: the value is wrong or missing, and no workspace uses the key. Support confirms both before deleting anything.